**Windows, files on `\\server\share`. Claude Code won't take it as a working directory. Fix?**

Map the share to a drive letter, then hand that drive to Claude Code with `--add-dir` when you launch it. If you mapped the share to `Z:`, that looks like this:

```
claude --add-dir Z:\
```

The refusal is deliberate. Claude Code doesn't accept most network paths as working directories, and a UNC share such as `\\server\share` is one of them. The reason is that simply looking up such a path can make contact with the host named in it. Note that the Windows workaround uses the launch-time flag, so pass the mapped drive as you start the session.